If an Enterprise Frontier Safeguards (EFS) Amazon S3 setup won't pass **Test setup**, check where the deployed file came from. A setup built from the CloudFormation template or Terraform file printed in Anthropic's documentation fails that test. Such copies are easy to recognize, because they lack Anthropic's real AWS organization ID and show the placeholder `o-xxxxxxxxxx` in its position.